**The `storage` type of block**

The `storage` type of block is a setting you can turn on for Claude Code's self-hosted Agent Proxy. It blocks S3 and Cloud Storage copies made with an AWS or Google Cloud key. The block is best-effort only. It is an addition to giving each secrets file entry the narrowest `allowed_hosts` list, the hosts that the entry's secret may be sent to.